`cma-with-repositories` and `cma-with-egress` are two scripts that a custom sandbox image for self-hosted Claude Managed Agents needs, and both run before the worker starts. The first clones one session's repositories; create it by copying `image-build/with-repositories.sh` from the release archive to `/usr/local/bin/cma-with-repositories`. The second points the session's tools at the egress gateway, if the server runs one; copy `image-build/with-egress.sh` to `/usr/local/bin/cma-with-egress`. Make both files executable.